A newly hired administrator inherits a Claude Desktop on third-party (3P) deployment and must find which servers Claude is permitted to reach. She needs them for testing before the change announced by the notice "Claude may stop connecting to some older servers". Searching the configuration for one setting name returns nothing.

On 3P, the list of allowed hosts is the configuration setting `allowedEgressHosts`, and its earlier name is `coworkEgressAllowedHosts`, so she should search for both. In the Enterprise Admin Console, the list is under **Organization settings > Desktop 3P > Capabilities > Allowed egress hosts**. The security change applies with the Enterprise Admin Console too, even though users there don't see the notice. She checks the listed servers from her users' network, plus those that plugins' command-line tools connect to, and has them ready by January 4, 2027.